**Preparing a Claude Code cloud session before Claude begins**

Suppose a project needs its dependencies installed by a script before Claude touches the code, a few variables defined, an API key stored as a network secret, and network access either permitted or blocked. In Claude Code, all four of those settings belong to the cloud environment. Since each cloud session runs in one, configuring the environment is how those choices reach the session.